**Forum thread: "I set the policy to `auto` and my session still stalls" (Claude Managed Agents, TypeScript)**

**Question.** My agent uses `permission_policy: { type: "auto" }`. I follow the session with `client.beta.sessions.events.stream(session.id)` and leave the loop on the first `session.status_idle`. Some runs quit with the work half done. I assumed `auto` meant no approvals.

**Accepted answer.** Two separate assumptions are failing here.

First, `auto` can still hand a decision back to you. When it reaches no determination on a call, the tool event arrives with `evaluated_permission: "ask"` and the call waits, exactly as it would under `always_ask`. Release it with a confirmation:

```typescript
await client.beta.sessions.events.send(session.id, {
  events: [{
    type: "user.tool_confirmation",
    tool_use_id: event.id,
    result: (await approve(event)) ? "allow" : "deny",
  }],
});
```

You supply `approve()`. It can prompt a human or apply your own rule.

Second, idle does not always mean finished. A `session.status_idle` event whose stop reason is `requires_action` says the session is waiting on your client, so keep streaming:

```typescript
loop: for await (const event of stream) {
  switch (event.type) {
    case "session.status_idle":
      if (event.stop_reason.type !== "requires_action") break loop;
      break;
    case "session.status_terminated":
      break loop;
  }
}
```

The `loop:` label lets `break` leave the `for await` statement and not just the `switch`.

**Follow-up.** It runs on a schedule with no one present. Can `approve()` just return true?

**Reply.** No. Never allow every paused call, and answer `deny` when the run is unattended.

**Another commenter.** Also watch what happens after the `for await` ends. The SSE stream can fail, or it can close with no error while the turn is still going. Only those two `break loop` cases prove the turn is over. If you have read neither status, reconnect.